**Remembering last week's conventions requires a decision up front**

By default, each Claude Managed Agents session begins with fresh context and loses its state when it ends. If the agent should recall project conventions or earlier mistakes, work out which memory stores (beta, persistent collections of text documents) it needs before creating the session. Attaching or detaching a store mid-run is unsupported, a restriction that sets stores apart from file resources. The stores you pick go into the creation request's `resources` array, spelled `Resources` in C# and Go.